A missing openpyxl library halts the TRES Finance contacts export. In that case Claude is instructed to stop and show the user a command that creates a virtual environment and installs the pinned version, 3.1.5:

```bash
python3 -m venv .venv && .venv/bin/pip install openpyxl==3.1.5
```

The dependency exists because the XLSX workbook of unidentified 3rd-party addresses is generated in Python with that library, as laid out by the TRES Finance plugin's `tres-export-3rd-party-contacts` skill for Claude Code.